# Where Claude Managed Agents Webhooks Are Available

Claude Managed Agents runs agents in sessions, which are long-running interactions. A webhook is an HTTPS delivery that Anthropic sends to a developer's endpoint when a major state change occurs, such as a session going idle to wait for input. Webhooks let an application learn about these changes without polling.

## Status and models

The webhooks feature is in beta, and that status is the same on every model. No supported model has webhooks at a different release stage from the others. An agent built on `claude-opus-5-6` and an agent built on `claude-haiku-5-5` both have webhooks in beta, so the wish to receive webhook events places no constraint on which supported model a developer picks.

## Platforms

Two platforms offer the feature:

| Platform | API | Status | Models |
| --- | --- | --- | --- |
| Claude API | Managed Agents | Beta | All models |
| Claude Platform on AWS | Managed Agents | Beta | All models |

The rows match in every column except the platform name. Webhooks are part of the Managed Agents API in both places.

## The beta header

Claude Platform uses beta headers to open experimental features and new model capabilities to developers before those features join the standard API. For Managed Agents webhooks, the required beta header is:

```text
managed-agents-2026-04-01
```

The value is named after Managed Agents as a whole and does not mention webhooks. It is the only beta header that the webhooks feature requires.